**Q: How do I kick off a build in the riv2025 agent demo, and can I skip the wait for it to notice my issue?**

In the archived `riv2025-long-horizon-coding-agent-demo` repository, you create a GitHub issue and add a rocket reaction to it. A poller runs every 5 minutes, and you can bypass it by running the "Agent Builder" workflow directly with the issue number and the `--repo` flag. The project's CLAUDE.md gives these commands, where `ISSUE_NUM` is the new issue's number:

```bash
gh issue create --repo KBB99/riv2025-long-horizon-coding-agent-demo \
  --title "[MVP] Canopy Build" \
  --body "Build the Canopy app as specified in BUILD_PLAN.md."
gh api repos/KBB99/riv2025-long-horizon-coding-agent-demo/issues/ISSUE_NUM/reactions -f content=rocket

gh workflow run "Agent Builder" --repo KBB99/riv2025-long-horizon-coding-agent-demo -f issue_number=ISSUE_NUM
```

The last command triggers the agent immediately.